**Q: Am I right that a bigger company usually deserves a higher multiple than a smaller peer? And what else moves it up or down?**

You are. In its premium/discount analysis for trading comps, the valuation reference of the initiating-coverage skill (equity-research plugin, Anthropic's anthropics/financial-services repository) says larger companies typically trade at a premium because of liquidity.

Size is one of five factors for applying a premium or discount. Higher growth supports a higher multiple, which the reference calls a growth premium. Higher margins do the same. Market leaders earn a premium for their market position. Geography also counts, in the form of developed versus emerging markets.